**Q: I remember Bain citing productivity gains somewhere around 30 to 50 percent on old codebases. Have I got that right?**

Yes, those are the figures. According to the August 25, 2026 announcement of the Bain & Company and Anthropic partnership, Bain helped clients achieve productivity gains of 30% to 50%. The range applies to a particular kind of work: multiple client engagements involving complex legacy codebases that lacked existing architectural context. The announcement presented these results as a suggestion of what Claude models combined with Bain's experience in business transformation and AI deployment can do.